So that both hybrid retrieval and graph traversal have something real to find, Anthropic spread the sample transactions of its MongoDB Atlas fraud-review example across five categories. Called lanes, they are clean approve, clear reject, structuring, high value and fraud ring. Borderline transactions are mixed in too, and for those the agent is meant to escalate instead of deciding automatically. The data, `seed_transactions.jsonl`, serves the Claude Managed Agents notebook `CMA_with_mongodb_atlas.ipynb` in the claude-cookbooks repository.